Runaway spending in one session of the Claude Managed Agents beta can be stopped with a hard cap. The session pauses at the cap, reporting `budget_reached`, and continues after you either change the cap or take it away. You set the cap at session creation through `budget`. Watch the unit when filling it in, because the amount counts cents, which makes "500" a $5 cap and "2000" a $20 cap.